# Replacing a Claude Tag Bundle's GitHub repositories

A Claude Tag Bundle can grant Claude access to GitHub repositories at two levels: write access and read-only access. The Claude API changes those grants through the beta endpoint Update Bundle Repositories:

`POST /v1/organizations/claude_tag/bundles/{bundle_id}/repositories`

The path parameter `bundle_id` identifies the Bundle and begins with `capp_`.

## Two lists, each replaced whole

The request body has two optional parameters, and each is an array of strings or null.

- `repositories` is the complete list of repositories with write access. Its entries take the forms that a read of the Bundle's repositories returns.
- `read_only_repositories` is the complete list of repositories with read-only access. Every entry that the update adds has the form `owner/repo`.

Neither parameter is a list of additions. Whatever is sent becomes the list, so a caller who wants to add one repository includes the existing entries alongside it. The endpoint ignores both the order of entries and their letter case.

## Omitted, null and empty

Three request shapes look alike but have two different outcomes:

| What the body contains for a list | Result |
|---|---|
| The parameter is left out | The list is unchanged |
| `null` | The list is cleared |
| `[]` | The list is cleared |

A body of `{"read_only_repositories": []}` therefore empties the read-only list and leaves the write list alone.

## The response

A successful call returns a `BetaClaudeTagBundleRepositories` object, which describes the GitHub repositories that the Bundle grants Claude write or read-only access to. A 200 response looks like this:

```json
{
  "bundle_id": "capp_011CZkZjLP1cWxj5EtMmdgbq",
  "read_only_repositories": ["acme/docs"],
  "repositories": ["acme/api", "acme-labs/*"],
  "type": "bundle_repositories"
}
```